A communications lead is tired of AI drafts that sound nothing like a person and asks colleagues whether any company has found otherwise. Anthropic's case study on the accounting firm Armanino records one such impression. AJ Yawn, Armanino's Partner in Charge for Product and Innovation, said Claude immediately stood out when the firm looked at all the models available on Amazon Bedrock. He singled out one generation: the models in the Claude 3 model family, he said, "felt like the first AI models that allow you to communicate like a human." The lead should treat this as Yawn's judgment about Claude 3 models, formed while Armanino was choosing a model for its AI applications.